`client.organization.service_accounts.workspaces` is the resource in the Anthropic Python SDK that manages the workspaces of one service account. Its `list(service_account_id, **params)` method sends GET /v1/organizations/service_accounts/{service_account_id}/workspaces and returns `SyncPageCursor[ServiceAccountWorkspaceMember]`. Its `add(service_account_id, **params)` method sends POST to that same path and returns one `ServiceAccountWorkspaceMember`. In the code, `client` is the SDK client and `params` holds the request's keyword parameters.

```python
page = client.organization.service_accounts.workspaces.list(service_account_id)
member = client.organization.service_accounts.workspaces.add(service_account_id, **params)
```